A general counsel receives a list of mismatches between her company's privacy policy and its practices. Each carries one of two capitalized labels, and she needs to know what separates them.

The list came from sweep mode of the policy-monitor skill, in the privacy-legal plugin of Anthropic's anthropics/claude-for-legal repository. Sweep mode scans saved outputs for approved practices, compares them with policy commitments, and classifies every gap into one of two classes. REQUIRED means the policy misrepresents current practice: what it says is not what the company does. ADVISABLE means the policy is silent on the practice. The dividing question is therefore whether the policy says something inaccurate or says nothing. Whichever label applies, the skill tells Claude to quote the current policy, describe the gap and draft suggested language, which a lawyer then reviews.